**Error 0x80073D28 when installing Claude Desktop for Windows**

Error 0x80073D28 is how Windows refuses a per-user deployment of the Claude Desktop MSIX, such as an Intune line-of-business app assigned to users or `Add-AppxPackage` run without administrator rights. The app includes a background service that runs Cowork's virtual machine, and Windows registers it only when Claude is installed with administrator privileges. The MSIX never installs without that service. To fix it, run Claude Setup with administrator approval, or provision machine-wide in system context:

```powershell
Add-AppxProvisionedPackage -Online -PackagePath "Claude.msix" -SkipLicense -Regions "all"
```